# Not every destination is a full web address

A recipe-clipping app passes each destination from Claude straight to its page loader, which chokes on `reload` and on a bare `example.com`.

Both values are legitimate in the browser toolset for Claude's browser use tool (beta, Anthropic Python and TypeScript SDKs). In a custom driver's `navigate` method, `input.url` is `"back"`, `"forward"`, `"reload"`, or a URL that the URL policy (the developer's allow-or-block function) let through. The URL arrives exactly as Claude wrote it, so the scheme may be missing. In the SDK example, the browser wrapper's `goto` adds `https://` to such a URL, matching what its policy does. The method acts on `input.tab_id` and returns `url`, `status` and `title`:

```python
def navigate(
    self, context: BetaToolsetCallContext, input: BetaBrowserNavigateInput
) -> BetaBrowserNavigateResult:
    page = self.backend.goto(input.url, input.tab_id)
    return BetaBrowserNavigateResult(
        url=page.url, status=page.status, title=page.title
    )
```